A Go handler that matches only `BashCodeExecutionToolResultBlock` can miss code execution output when the Claude request also contains a tool whose `AllowedCallers` includes code execution. Web search has that setting by default from `web_search_20260209` onward. In such requests the Anthropic Go SDK may deliver a different block, still with `Content.Stderr` and `Content.ReturnCode`, and with `Content.Stdout` except for encrypted results. Add a case for it under the name `CodeExecutionToolResultBlock`.

```go
switch b := block.AsAny().(type) {
case anthropic.BashCodeExecutionToolResultBlock:
    fmt.Println(b.Content.Type)
case anthropic.CodeExecutionToolResultBlock:
    fmt.Println(b.Content.Type)
}
```